# Self-test: Claude Code features for SDK, plugin and MCP integrators

**1. An application built on the SDK must show effort options only for models that support them. What should it read?**
The model info fields `supportsEffort` and `supportedEffortLevels`. Claude Code 2.1.49 (February 19, 2026) added them, together with `supportsAdaptiveThinking`, so that SDK consumers could discover model capabilities.

**2. The first telemetry events from an SDK caller have no account metadata. Which fix was released, and when?**
Version 2.1.51 (February 24, 2026) added `CLAUDE_CODE_ACCOUNT_UUID`, `CLAUDE_CODE_USER_EMAIL` and `CLAUDE_CODE_ORGANIZATION_UUID`. With these environment variables an SDK caller provides account info synchronously, which eliminated the race condition behind the missing metadata.

**3. A plugin author wants the plugin to come with default configuration. Which file does it ship?**
A `settings.json` file. Plugins became able to ship one in 2.1.49.

**4. Which setting stops claude.ai MCP servers from being made available in Claude Code?**
MCP is the open standard for connecting Claude to outside servers. The opt-out is the environment variable `ENABLE_CLAUDEAI_MCP_SERVERS=false`, added in version 2.1.63 (February 28, 2026).

**5. During MCP OAuth authentication, the automatic localhost redirect fails. Is the sign-in lost?**
No. Version 2.1.63 added a manual URL paste fallback, so the user can paste the callback URL to finish authenticating.

**6. What is the earliest version that includes everything in questions 1 to 5?**
Version 2.1.63, since the MCP opt-out and the OAuth fallback were the last of these features to arrive.